Before scheduling a job that pulls Claude spend from the beta Usage and Cost Analytics API, check which kind of organization it will run against. If the organization lives in the Claude Console, either an `org:admin` OAuth token or an Admin API key gets the job through to `/analytics/cost` and `/analytics/usage`. If it is a Claude Enterprise (claude.ai) organization, give the job a `read:analytics` key.